Product engineers may stop reading vulnerability reports, including those needing an immediate patch, once too many turn out to be duplicated or overrated in severity. Maintainers of open source projects face this most, since reports reach them from the many users who rely on their software. The remedy for this alert fatigue is the step that ranks patching priority, separate from verification, which only establishes exploitability. Anthropic calls that step triage, and its May 2026 Claude Opus guide "Using LLMs to secure source code" says it became the bottleneck once models could produce candidates quickly and in large numbers.